A build or test that Claude launches, a background command whose output streams back to Claude, and a PowerShell command all come from tools that execute shell commands in Claude Code: respectively Bash, Monitor, and PowerShell, the last of which is available only if you turn it on. Commands from these three tools, together with whatever programs those commands start, are what Bash sandboxing covers when it is enabled. Subagents share the same sandbox rather than getting a separate one.